**Q: The same reviewer agent is on my roster and in `workflows.predefined_agents`. Its threads look identical. Which came from delegation and which from a workflow run?**

**A:** Check `workflow_run_id`. In Claude Managed Agents (beta), a thread created for a dynamic workflow run carries that run's `workflow_run_id`, and so does the `session.thread_created` event announcing it. On every other thread, and on its `session.thread_created`, the field is `null`.

The `agent` field won't help. For an agent listed in `workflows.predefined_agents`, it holds that agent's snapshot, just as on a roster agent's thread. The same ID also lets you group a run's threads, as in this Python example over thread dicts:

```python
by_run = {}
for thread in threads:
    if thread["workflow_run_id"] is not None:
        by_run.setdefault(thread["workflow_run_id"], []).append(thread)
```